A request limited to 4,096 output tokens at the top level, or an executor running under a task budget, places no ceiling on the advisor model's consultation. In the Claude API's advisor tool (beta), the top-level limit governs only the executor model, and the advisor's tokens are not taken from the executor's task budget. For a direct cap on the advice in the Messages API, put `max_tokens` on the `advisor_20260301` tool definition itself.